**Error handling in server-side fallback**

Server-side fallback, a Claude API beta that retries a refused request on another model, treats the fallback model's errors in two ways. A 429 or 529 from that model is never passed on, and the caller receives the previous model's refusal in its place. A server error that happens once the fallback attempt has started does reach the caller, just as it would on a direct request to that model.